Storage location and key ownership are separate decisions for an organization using Claude. Data may be written to the organization's own bucket under Enterprise Frontier Safeguards (EFS, in beta), or it may sit on Anthropic-managed storage, the default. In both cases the encryption can use an Anthropic-managed key or a key that the organization keeps in its own key management service. When the organization holds the key in that way, it is using a customer-managed key.